**`/add-dir`, `--add-dir` and `additionalDirectories` under Claude Code's read and write blocks**

`/add-dir <directory>` adds a working directory from inside a running Claude Code session. The `--add-dir <directory>` flag does the same at startup, and so does an `additionalDirectories` entry in user or managed settings. Any of the three lets Claude reach one directory outside the project while `permissions.blockReadsOutsideWorkingDirectories` or `permissions.blockWritesOutsideWorkingDirectories` is `true`. An allow rule is no substitute, because none lets Claude's file tools through either block.

```bash
claude --add-dir /opt/shared/reference-docs
```